Sessions in Claude Managed Agents (beta) don't necessarily pick up stricter settings that you apply to their environment mid-run. A session that was already running at the time of the change can keep the old limits until it ends. So after turning off `allow_package_managers`, for example, or making any other tightening change, stop the sessions that were in progress and start new ones.